`worktree.sparsePaths` is a Claude Code setting that limits what gets written to disk when Claude creates a git worktree, a separate checkout that isolates changes from the main one. It relies on git sparse-checkout and writes only the directories you list plus the repository's root-level files. In a large repository, worktrees then start faster and use less space. Each path in the list is relative to the repository root.